Connect tokens should be issued one per install on a Claude Enterprise MCP tunnel that runs on several clusters or hosts. An install is one copy of the tunnel stack, and giving each a separate token means that revoking one keeps the others connected. On Helm the token is held in a Secret such as `tunnel-connect`, and on Docker Compose it is `connect-token` in `data/`. When an added host becomes the first host, everything in `data/` is copied to it from the first host except `connect-token`.